Ingrid has written several handlers for her email assistant, covering newsletter archiving and bug forwarding, yet the agent never offers them. Nothing in its instructions says that they exist.

The Actions Specification (v2) of the Claude Agent SDK email-agent demo calls for adding an "Action Capabilities" section to the agent's system prompt. Actions are operations that users run by clicking a button, and each is built from a template. The prompt addition has three parts: a dynamically loaded list of available templates, the format for creating actions, and guidelines for using them. It begins:

```markdown
## Action Capabilities

You can create interactive action buttons that users can click to execute specific operations.

### Available Action Templates:

{INSERT LIST OF TEMPLATES HERE - dynamically loaded}
```

The headings "How to Create Actions:" and "Guidelines:" follow. Ingrid fills the placeholder with her loaded templates.